**Discovering tools without losing the cache**

Editing the `tools` parameter of a Claude API conversation alters the front of the prompt prefix and invalidates the entire prompt cache, so a developer might expect any newly available tool to cost the cache. Discovery avoids that outcome when the schemas Claude finds are appended to the request instead of being swapped in, and the cache survives. Appending is what the server-side tool search tool does with each schema it discovers.